**Q: I'm about to install the Monta plugin for Claude. I need to get credentials from Monta first, right?**

Right. The Monta plugin, which lets Claude operate EV charging infrastructure through the Monta API, requires Monta API credentials. They come in two parts, a Client ID and a Client Secret, and you create them in Monta Hub. Once the plugin is installed, its Claude marketplace listing tells you to run this:

```
/monta:setup
```

That brings in the plugin's setup skill, which connects Claude to the Monta API and verifies the connection. The same skill is meant for questions about how to get the credentials.